Last month Claude Sonnet 5 produced a handsome landing page for a payments startup from a two-line request. Encouraged, the same developer asks it to "design the transaction history view" and adds nothing else. The result resembles the landing page and feels wrong for a screen full of amounts and dates.

On open-ended frontend and design briefs, Claude Sonnet 5 might settle into a consistent default visual style. This house style can read well for some briefs, yet be a poor fit for dashboards, dev tools, fintech, healthcare, or enterprise apps. A payments screen falls in that group, so its look should not be left open.

Two approaches reliably change the outcome: specifying a concrete alternative, such as exact colors, typography and layout, or having the model propose options before building. Generic corrections tend only to move it to a different fixed palette.